**Anthropic's warning in the auto mode notice**

Anthropic's auto mode deprecation notice of December 18, 2026 carried a warning for users who skip the required updates before February 16, 2027. They may lose access to auto mode, and their scripts, CI jobs and runners may fail, "in some cases without a clear error." The updates are needed because auto mode in Claude products will require server-side safety checks from that date, while client-side checks will stop working.